**Why doesn't @anthropic-ai/sdk just work in my front-end bundle?**

That behavior is deliberate. The Anthropic TypeScript SDK lists web browsers among its runtimes, but browser use is switched off by default. The reason is your API credentials: the SDK authenticates to the Claude API with a credential such as an API key, and running it in a web page could expose that credential.

So a browser needs different treatment from the other supported runtimes, which include Node.js 20 LTS or later (non-EOL), Deno v1.28.0 or higher, Bun 1.0 or later, Cloudflare Workers and Vercel Edge Runtime. Making the Claude API call from one of those, rather than from the page, keeps the key out of code that ships to the browser.